After submitting a season's worth of lesson summaries to Claude in one go, a sailing school's C# app discards what the call returned. Now the developer cannot work out what to pass when checking progress, and she is about to try one of the labels she gave the individual lessons.

Those labels, the `CustomID` values, identify single requests. The Message Batches API identifies the whole job by a different value. In the Anthropic C# SDK, the object returned by `client.Messages.Batches.Create` carries an `ID`, and `batch.ID` is the argument for both follow-up calls:

```csharp
batch = await client.Messages.Batches.Retrieve(batch.ID);

await foreach (var item in client.Messages.Batches.ResultsStreaming(batch.ID))
{
    Console.WriteLine(item.CustomID);
}
```

`Retrieve` re-fetches the batch so that its `ProcessingStatus` can be checked for `"ended"`. `ResultsStreaming` delivers the per-request results, in any order. Her fix is to keep the return value, as in `var batch = await client.Messages.Batches.Create(...)`, instead of throwing it away.